`url_policy` is an option of the browser toolset (`browser_toolset_20260801`) in the Anthropic Python SDK. It takes a function with the signature `url_policy(context, url)`, which the SDK runs on each `navigate` call before the call reaches your browser driver. Returning `None` allows the address, and raising `ToolError` from `anthropic.tools` refuses it. The `back`, `forward` and `reload` actions never go through this function. If the option is left unset, `navigate` is not checked.

```py
from anthropic.tools import ToolError
from anthropic.tools.browser import BetaURLContext

def policy(_context: BetaURLContext, url: str) -> None:
    if url != "https://example.com/":
        raise ToolError(f"blocked: {url} is not allowed")
```